A developer named Tomás has wired a meeting room server into Claude Code and asks for a room for six people at 10 a.m. tomorrow. Claude replies that nothing is free, though he suspects Room 215 is empty. Now he has two suspects: Claude decided which tool to call and what inputs to send, and the MCP server did the work. To check the reply he would first have to find out which tool and inputs Claude chose.

The MCP Inspector removes one suspect. In it, Tomás takes Claude's place: he works from the same list of tools, picks `find_available_rooms` and chooses the inputs himself. The server sends him exactly the result it would send Claude. If an available room is missing, the bug is in the MCP server. This is why developers should call each tool themselves in the Inspector before connecting a server to Claude.